Anthropic's cost guide of August 4, 2026 matched each model in the Claude family to a type of work: Fable for the hardest problems, Opus for long-horizon work and coding, Sonnet for everyday work and analysis, and Haiku for high-volume and routine tasks. It said that many organizations use several models, often on the same project. As a hypothetical example, an insurance company might have a frontier model help an adjuster evaluate a complex commercial claim while Haiku tags and triages the documents feeding into it.